**Keeping a plugin from redirecting or re-signing model requests in Claude Code**

Where a model request is sent, and what signs it, depends on several environment variables: base URLs, provider switches, proxy and certificate names, and the sources of the sign-in. `CLAUDE_CODE_EXTRA_BODY` and `CLAUDE_CODE_EXTRA_METADATA` are merged into the request body. A plugin that a person installs is refused when it tries to write or unset any of these with `$.env.set`. The list lives in `hooks/policy/routing-variables.ts` of `sec-default`, the organization security mod shipped inside Claude Code.